**Key's registered in the Claude Console. How does a workspace start using it?**

You attach it, and that step is permanent. A customer-managed encryption key (CMEK) attached to a Claude Platform workspace can't be removed or replaced, and if the key is deleted, Anthropic can't recover the data it protects. On the Data retention page:

1. Select the workspace from the dropdown menu at the top.
2. Under **Encryption key**, choose the key and click **Save**.
3. Select the checkbox confirming that you have read the CMEK documentation, then click **Confirm**.

**Workspace settings updated.** appears. Once the key takes effect, your cloud provider's audit log shows Anthropic's calls to it. For Azure Key Vault, that trail requires a diagnostic setting for the `AuditEvent` log category on the vault.